While adding video sessions to a long-running C++ codebase, a maintainer hits a compiler complaint about which edition of the language is in use, and she wonders which one the video library expects.

According to the "Common Build Errors" guide in the Zoom plugin, the Zoom Video SDK for Linux requires C++17. The guide lists the compiler error "ISO C++17 does not allow dynamic exception specifications" and gives as its solution two CMake settings:

```cmake
set(CMAKE_CXX_STANDARD 17)
set(CMAKE_CXX_STANDARD_REQUIRED ON)
```

`CMAKE_CXX_STANDARD` selects version 17 of the C++ standard, and `CMAKE_CXX_STANDARD_REQUIRED` set to `ON` marks that standard as required. The guide's fix uses both lines together. The Zoom plugin is a partner-built Claude plugin published in Anthropic's knowledge-work-plugins GitHub repository, and this entry appears among its compiler errors.